Two colleagues at a game studio have asked for more room to spend on Claude, and the studio's producer has decided to say yes to one and no to the other. A tools programmer wants to carry out both decisions from a script. In the Claude platform's organization API, these asks are spend limit increase requests, and a pending request is decided with a `POST` call whose path contains the request's ID.

To approve a pending request:

```
POST /v1/organizations/spend_limit_increase_requests/{spend_limit_increase_request_id}/approve
```

To deny a pending request:

```
POST /v1/organizations/spend_limit_increase_requests/{spend_limit_increase_request_id}/deny
```

The two paths differ only in the final segment. The programmer puts the first colleague's request ID into the `/approve` path and the second colleague's into the `/deny` path.